A request that cancels a Message Batch on the Claude API can carry a version string such as `2026-10-21` and a workspace ID as HTTP headers. The Cancel a Message Batch endpoint marks both of these string headers as optional. The version value travels in `anthropic-version`, and the workspace ID travels in `anthropic-workspace-id`. Identifying the batch itself is separate: that is done by `message_batch_id` in the URL path.